Step 1 of send mode in the ip-legal `cease-desist` skill (Anthropic's claude-for-legal repository) is "Identify the right." Send mode is the mode for drafting a cease-and-desist letter. Claude asks in one batch whether the right is a trademark, a copyright or both. For a registered trademark it wants the office (USPTO, EUIPO, UKIPO or national), registration number and classes; for a common-law-only mark, the first-use date and geographic scope. For a copyright it wants the title, registration number and date, or confirmation that it is unregistered. Registered rights are cited by number, and common-law rights get the first-use evidence paragraph.